**Is there a way to get at my Zoom meetings from inside Claude?**

Yes. Zoom for Claude is a connector listed in the Claude marketplace, and its tagline sums up its purpose: "Search, recap, and act on your Zoom meetings." Once it is added to Claude, a user can look up past Zoom meetings, get a recap of what was said, and act on the results. The listing describes natural-language search across meetings, retrieval of assets such as AI summaries and recordings, and follow-up work like drafting agendas and picking out action items. The marketplace page has an "Add to Claude" button for the connector.